Claude in Chrome, the extension that lets Claude work in a user's own Chrome browser, is managed in Organization settings > Claude in Chrome. That is separate from the setting for the Claude Cowork built-in browser. Claude in Chrome is on by default on Team plans and off by default on Enterprise plans. Any site allowlists and blocklists an organization configures on that settings page apply when Claude works in the extension.